**My Claude Code mod has release notes already written in Markdown. Can I show them in a pane so they look like Claude's replies?**

Yes. A Claude Code mod draws its interface from elements, and the `Markdown` element formats text the way Claude's replies are formatted. That makes it the right pick for content that already carries its own formatting, while `Text` is for strings you style yourself. Put the content in the `text` prop. `Markdown` does not take it in `children`, which is easy to get wrong if you have been writing `Text({ children: [...] })`.

```javascript
Markdown({
  text: '## Release notes\n\nThis build has **two** fixes and one `flag`:\n\n- Faster start\n- Fewer prompts\n\n> Quoted text',
})
```

The mod gets `Markdown` from `$.ui.resolve(e)` inside its `ui.render` handler and returns the element from there.